# Deployment checklist: CLI requirements for the Claude Agent SDK for Python

The SDK communicates with a CLI, and some SDK options depend on that CLI's version. Check each item before shipping.

- **`verbatim_prompts` needs CLI 2.1.248+.** SDK 0.2.158 added this `ClaudeAgentOptions` setting, which defaults to `False`. Setting it to `True` turns off `@path` file expansion and slash-command dispatch, so untrusted text inlined into a prompt cannot trigger unintended file reads or command execution. It applies to `query()`, `ClaudeSDKClient.connect()` and `ClaudeSDKClient.query()`, whether the prompt is a string or an async iterable. An older CLI produces a logged warning.

- **`snapshot` needs CLI 2.1.257+.** SDK 0.2.153 put this field on `SystemPromptPreset` and introduced the `SystemPromptCustom` typed dict. Choose False while editing `append` text, since the system prompt is then rebuilt for each request. Choose True to hold the prompt recorded on the session's first request and get better prompt caching when sessions resume.

- **`on_failure="block"` needs a CLI that supports it.** SDK 0.2.177 added `on_failure` to `HookMatcher` to control what follows a failed hook callback. Under `"block"`, three failures stop the action: an exception, a `None` return, and a return value that the CLI rejects. Under `"continue"`, the default, a failure counts as no decision. An older CLI is a hard error here, because connecting with `"block"` raises `CLIConnectionError`.

- **Review hook return values at the same time.** SDK 0.2.166 added typed output classes for individual hooks and filled in missing input fields. Hook code can use them to work with precise types rather than untyped dicts.